Claude Academy, at academy.claude.com, is Anthropic's site of courses on using Claude. Its basic record is the enrollment, which is one member's record in one course. A member who takes three courses therefore has three enrollments. The Admin API lists these enrollments for a Claude Enterprise organization, and the organization's own systems can use that list to show who took which course and who completed it.